`span.model_request_end` is a Claude Managed Agents event whose `model_usage` field supports cost tracking and efficiency analysis. That field reports four token counts: cache creation, cache read, input and output. Alongside it, the event has `is_error`, `model_request_start_id` and `processed_at`.

```json
{
  "type": "span.model_request_end",
  "id": "sevt_456",
  "is_error": false,
  "model_request_start_id": "sevt_123",
  "model_usage": {
    "cache_creation_input_tokens": 0,
    "cache_read_input_tokens": 6656,
    "input_tokens": 3571,
    "output_tokens": 727
  },
  "processed_at": "2026-04-07T04:11:32.189Z"
}
```